**I'm new to estimating. What does quote-build in the Claude for Manufacturing plugin do if the customer never mentioned payment or freight terms?**

The skill has Claude read four commercial terms on the intake form: payment, freight, packaging and liability. A term the form states goes into the quote as given. When a term is null, Claude quotes against the plant's standard for it, names that assumption on the exclusions list, and keeps the row in the missing register instead of filling the gap silently. There is a third case. If the `customer-inquiry-intake` skill, which produces the intake form, flagged a stated term as clashing with the plant's standard, that flag also goes onto the exclusions list. Reaching the quote stage does not resolve it.